**I assumed the Rust SDK only talks to Anthropic's own API. Our team reaches Claude through a cloud provider, so do we have to write our own client?**

No, the Anthropic Rust SDK (in beta) has a client for each cloud platform. Five Cargo features turn them on:

- `bedrock`: Amazon Bedrock, both `bedrock-mantle` and `bedrock-runtime`
- `aws`: Claude Platform on AWS
- `vertex`: Claude Models on Google Cloud (Google managed)
- `google-cloud`: Claude Models on Google Cloud (Anthropic managed)
- `foundry`: Microsoft Foundry

Enable the feature, then import the matching module from `anthropic::platforms`. After `cargo add anthropic --features vertex`, with the Tokio runtime installed, this builds a client:

```rust
use anthropic::platforms::vertex;

#[tokio::main]
async fn main() -> anthropic::Result<()> {
    let client = vertex::ClientBuilder::from_env()
        .region("global")
        .project("my-project")
        .build()?;
    Ok(())
}
```